# A backup file exists, but the terminal showed an error

Late in a maintenance window, an engineer at a crop-monitoring company runs the pre-upgrade database backup for self-hosted Claude Managed Agents. An error message appears, yet a `.dump.age` file sits in the directory, and he is tempted to carry on.

He shouldn't. On both Kubernetes and Docker Compose, any error from the backup command means that the backup isn't usable. The cause has to be fixed and the backup made again before the upgrade continues.

The order matters because starting the new release runs a migration, a database schema change that can't be undone, and a rollback might depend on restoring this backup. The engineer finds the cause, reruns the `pg_dump` and `age` pipeline under an unused file name, and sees no errors. For added certainty, the backup can also be tested to confirm that it loads.